**Q: Just ran `ant auth login` and it went fine. Do I also have to export some variable before my Java program can talk to Claude?**

No extra export is required. In the Anthropic Java SDK, `AnthropicOkHttpClient.fromEnv()` can take its credentials from the profile that `ant auth login` created:

```java
AnthropicClient client = AnthropicOkHttpClient.fromEnv();
```

That profile is one of three credential sources the method understands. The other two are the environment variables `ANTHROPIC_API_KEY` and `ANTHROPIC_AUTH_TOKEN`. Your Java code is identical in all three cases, so a machine that has a login profile and a machine that has one of the variables set can run the same line. This setup is the preferred one for local development, and it keeps keys out of the code.